**Q: I've heard the code-migration skill in Anthropic's Claude Code Migration Kit can recommend quitting partway, and that it reports numbers instead of summaries. True?**

Both are true. Among its constant behaviors, the skill says that "Don't migrate" and "stop here" are valid recommendations at every gate, the sign-off points that end each workflow. That applies at later gates as much as at the feasibility verdict. For status, the skill tells Claude to report progress as burndown numbers, not prose, taken from the kit's queue script:

```
queue_runner.mjs status
```

The script lives at `scripts/queue_runner.mjs` and serves as the translation queue.